**Are model, prompt and token limit separate arguments when sending a message to Claude from TypeScript? I keep guessing the order.**

There's no order to remember. In the Anthropic TypeScript SDK, `client.messages.create()` accepts a single object holding all the parameters, and you `await` the call:

```typescript
const client = new Anthropic();

const params: Anthropic.MessageCreateParams = {
  model: "claude-opus-5-6",
  max_tokens: 1024,
  messages: [{ role: "user", content: "Suggest a name for a bakery" }]
};
const message: Anthropic.Message = await client.messages.create(params);
```

Your prompt goes inside `messages` as an entry with a `role` and `content`. The two annotations are types that ship with the SDK: `Anthropic.MessageCreateParams` describes the request object, and `Anthropic.Message` describes the result. You can also pass the object inline without declaring `params` first.